**New here. Setting up GitHub for Claude Managed Agents seems to involve both an "agent" and a "session." What goes in each?**

The agent describes what is available, and the session supplies the credentials and the code. In the TypeScript SDK, `client.beta.agents.create` declares the GitHub MCP server in `mcp_servers` and lists the `tools`, with no auth anywhere in that call. Then `client.beta.sessions.create` attaches the vault holding the GitHub MCP OAuth credential through `vault_ids` and mounts the repository through `resources`:

```ts
const session = await client.beta.sessions.create({
  agent: agent.id,
  environment_id: envId,
  vault_ids: [vaultId],
  resources: [
    {
      type: 'github_repository',
      url: 'https://github.com/owner/repo',
      authorization_token: process.env.GITHUB_TOKEN,
    },
  ],
});
```

The `authorization_token` here is the repo clone token, which is separate from the MCP credential in the vault.